"The deeper setting got 28 of 30, the shallower one got 27, so deeper wins," reads the pull request for a wine-pairing recommender. Each setting was run exactly once, and the mean costs differ by a few cents.

Neither gap supports a conclusion. In a single-run effort sweep on the Claude API, where the same requests are tried at different values of `output_config.effort`, a difference of a task or two in pass rate, or of cents in mean cost, is within noise. The remedy is repeat trials, limited to the settings still in contention. If `low` was clearly worse and only `medium` and `high` are close, the developer reruns those two. Extra trials cost money, so he proposes them together with what they will cost.